**Trade-off: hold the interim output or resend the request?**

A crawler agent uses async tools on the Claude Messages API. It answered `crawl_site` with a first running result (the immediate `tool_result` with `status: "running"`). Claude's next response hit `max_tokens` in the middle of a tool call, so the application discarded it, as it might discard an empty response. The `user` message with the first running result again ends `messages`, and it can hold only one result for `crawl_site`.

Now the crawler lists 40 broken links and keeps running. Output doesn't belong in a first running result, so that block stays untouched and the list isn't sent yet. Two routes remain.

| | Hold | Resend |
| --- | --- | --- |
| Action | Keep waiting and put the list in the call's final result | Send the request again, then send the list as a late result after Claude's response |
| Claude sees the list | When the crawl ends | Sooner |
| Suits | Output that nobody needs early | Output that Claude could act on now |

On the resend route, the API adds one or two input tokens for each line of a late result's output, so 40 lines add 40 to 80 tokens.

The choice disappears when the trailing message holds a *progress update* for the call, meaning a later running result that the application sent. That block is replaced by one with the earlier output, the new output and the new result's `status`. Dropping the earlier text would lose it.

The term has a namesake. Where Anthropic covers thinking and model migration under "Progress updates between tool calls", it means notes that Claude writes, which have no bearing on this rule.